During long refactoring sessions, Lucía's agent condenses its conversation into a summary. Later she wants to reread the early discussion in full, and she is also curious what the summary ended up saying.

The Claude Agent SDK calls this step compaction and has a hook, a callback run on an agent event, on each side of it. `PreCompact` fires on a conversation compaction request, which is the moment to archive the full transcript before summarizing. It is available in both the Python and TypeScript SDKs. `PostCompact` fires when compaction completes and suits logging the generated summary. It is TypeScript-only.

A TypeScript agent can register both keys in the `hooks` object of its `options`. If Lucía works in Python, she can archive the transcript with `PreCompact`, but she has no `PostCompact` event for capturing the summary afterward.